Direct key access such as `info["origin"]` can raise a `KeyError` in a Python AI security server for Inference hooks, the feature reserved for Claude Enterprise organizations. Unknown or inapplicable fields are missing altogether, never set to `null`, and a tool can arrive described by nothing more than `{"type": "client"}`.

```python
info = block["tool_info"]   # block is a tool_use block
kind = info["type"]         # on every tool
origin = info.get("origin") # may be absent
```

This object, `tool_info` in a tool call frame, reports who runs or provides the tool, not what it can reach.